Ravi's consultancy is moving its Claude Desktop management into Anthropic's admin console. Some Windows developers use an `ssh` program from another vendor, and others have a copy installed under their own profile's local app-data folder. Ravi plans to paste both paths into the new setup.

Neither will work from there. For SSH remote sessions, the `sshClientPath` setting names the SSH program that Claude Desktop uses. When the setting comes from the Enterprise Admin Console, a client that isn't Microsoft's doesn't connect, and neither does a path that starts with `%LOCALAPPDATA%\`. Leaving the old values in the registry doesn't help, because the console's configuration replaces the registry's `sshTransport` and `sshClientPath` even if it leaves the keys out.

With `sshClientPath` unset, a usable client is Microsoft OpenSSH (Win32-OpenSSH) 9.4 or later, so Ravi checks that his developers' PCs have it.